An organization owner who tries to switch Claude off for a channel by hand and gets refused has run into Claude Tag read-only mode. Owner status doesn't override a change that this mode refuses, whether the attempt comes from claude.ai or from Slack. The programmatic counterpart is the Claude Tag API, a beta limited to Claude Enterprise organizations, and its beta header value is `experimental-claude-tag-2026-10-21`.